Consultations with the advisor in Claude Managed Agents (beta) cannot break the agent's turn by going wrong. A consultation is the primary thread's mid-turn request for guidance from the advisor model, and it runs in its own platform-spawned thread named `anthropic.advisor`. If it fails, the agent receives a generic notice and carries on. The outcome is the same when the client abandons it by sending `user.interrupt` with the advisor thread's `session_thread_id`. An interrupt sent at session level is different, since it halts every thread, the primary one included.